Hana, a finance lecturer preparing a class demo in Jupyter, asks Claude for a spreadsheet with a chart. After forty seconds the cell still displays `[*]`, so she assumes it froze, stops it and tries again, three times in a row.

The wait is normal for Anthropic's `xlsx` skill, the beta Claude Skill that builds Excel files through `client.beta.messages.create` in the Python SDK. Document generation with Skills involves code execution and file creation, and both take time. The Claude Cookbook tutorial "Introduction to Claude Skills" (October 14, 2025) puts an Excel file with charts and formatting at typically 1-2 minutes. The `[*]` marker means that the notebook cell is still running.

Hana should leave the cell uninterrupted until it completes. Very complex documents may take longer, so a focused example suits her live demo.